A freelance developer's Zoom Team Chat bot works after launch, but about an hour later its API calls stop being accepted, and she cannot find a renewal token anywhere in the response. None exists. According to the Zoom plugin's OAuth flows guide (anthropics/knowledge-work-plugins), Zoom's Client Authorization (Chatbot) flow issues an access token that lasts 1 hour and provides no refresh token.

The fix is to request a new token when the old one expires. The flow requires only two credentials, a Client ID and a Client Secret, and no user takes part, so the bot's backend repeats the original request: a POST to `https://zoom.us/oauth/token` with `grant_type=client_credentials` and both credentials in a Basic header. The response includes `expires_in` next to the new `access_token`, which is again valid for 1 hour.